**Confirming that charts render inline in the Claude finance assistant demo**

A chart appearing inline in the conversation is the success condition for a live test of Anthropic's copilot-kit-ag-ui demo. The prompt "show me a growth projection for $500/month at 7%" triggers a visual tool when sent in the web app at http://localhost:5173. Getting there requires real Anthropic credentials, a one-time `ant apply agents environments` (which provisions the agent with the `ant` CLI) and then `npm run dev`. These steps come from the demo's Claude Code skill, `verify`, in the claude-quickstarts repository.